**Q: Am I right that Claude 3.7 Sonnet can either answer fast or think at length where I can see it?**

That matches how Anthropic described it. In the announcement of the upgraded Anthropic Console, the company said Claude 3.7 Sonnet can produce near-instant responses or extended, step-by-step thinking that is made visible to the user. The same announcement called Claude 3.7 Sonnet "our latest and most intelligent model to date," a description that reflects Anthropic's view when that post was written. The upgraded Console added support for the model along with control over its extended thinking budget.